# Five mistaken assumptions about key and storage webhooks

Each claim below concerns organization webhooks (beta, Claude API) for customer-managed encryption keys (CMEK, event prefix `external_key`) or customer-owned storage buckets (prefix `external_storage`).

**"I can fire a test event at my endpoint."** Neither group offers one. It takes a real refusal from your key management service (KMS) to start the key events, and Anthropic's daily bucket check is the sole trigger for the storage events.

**"My Messages API request succeeded, so the key is healthy."** Success is possible for up to 1 hour after a key stops working. Resend the request an hour after `external_key.failed`. Once you've made a fix, rerun key validation and the per-workspace requests yourself, since `external_key.recovered` might not come.

**"Failed and recovered always alternate."** Either one can be missed. A handler might see two `external_key.failed` events back to back, or an `external_key.recovered` that had no failure before it. Add other signals: alert on the Messages API errors `cmek_key_disabled`, `cmek_key_network_blocked` and `cmek_key_unreachable`, and catch up on missed events at a regular interval.

**"Every bucket we registered is watched."** The daily check looks at buckets that a workspace uses for Sealed Safety Data, plus buckets in the `draining` status, meaning workspaces have stopped using them. For a bucket that receives only Transcripts and Safety Cases, these events aren't something to rely on.

**"We have no encryption key, so nobody gets storage emails."** When a bucket fails or recovers, Anthropic usually emails members whose role permits managing encryption keys, such as `admin`. The role is what counts, and the organization needs no key.